**I store tool results in a dict keyed by `tool_use_id`. Any risk?**

Yes, you can overwrite a result and never inspect it. With async tools, an application can answer a tool call right away and then send the tool's actual output after the conversation has moved on. In an Inference hooks transcript (Claude Enterprise organizations only), each of those arrives as its own `tool_result` block, so several blocks can carry the same `tool_use_id`. Have your AI security server keep a list per ID. In Python:

```python
results.setdefault(block["tool_use_id"], []).append(block)
```

Then run your checks over every block in each list.